**Q: Our analysts already use the `meeting-prep-agent` Cowork plugin from anthropics/financial-services. Am I right that the managed-agent directory with the same name is that same agent, packaged differently?**

Yes. The Meeting Prep Agent in Anthropic's GitHub repository anthropics/financial-services produces a briefing pack before every client meeting, and it ships in two forms. One is the `meeting-prep-agent` Cowork plugin that analysts install. The other is the directory `managed-agent-cookbooks/meeting-prep-agent`, the Managed Agent cookbook for `POST /v1/agents`, which has the same source as the plugin. The cookbook directory is a deploy manifest that references the canonical system prompt and skills from the matching plugin, so there is one source of truth. A platform team deploys it as a Claude Managed Agent behind its own workflow engine.